item, a CRM (customer relationship management) listing in the Claude marketplace, says that it connects live context from seven kinds of data: contacts, companies, deals, lists, saved views, notes, and relationship history. The listing gives the purpose of that connection as letting the assistant answer account questions, find the right records, and help move work forward without the user jumping between tabs.